A clinical research associate who visits trial sites needs to trace every bottle of study drug from the pharmacy shelf to a participant and back. She asks a colleague drafting the next protocol to spell out those records. With the clinical-trial-protocol skill from Anthropic's anthropics/healthcare repository, Claude writes them under dispensing and accountability in protocol Section 6.3. The dispensing process includes pharmacy verification and double-check procedures. Tracking relies on drug accountability logs and subject ID assignment. Dispensing is documented with the date dispensed, quantity, lot number and expiration date. Unused product has procedures for return and reconciliation, and expired or unused product has procedures for destruction. Finally, the skill asks for an audit trail, which it describes as record-keeping for regulatory inspection.